Before writing code that uploads Plugin versions, check what kind of organization will run it. A Claude Platform (Claude Console) organization has no access, and neither does an organization with HIPAA readiness turned on. Access is reserved for Claude Enterprise organizations. These rules apply to the whole Claude Plugins API, so they also decide who can use its Create Plugin Version endpoint.